One set of qualified zero data retention (ZDR) terms spans two Claude Platform features: no storage of prompts or Claude's outputs, caching of only the JSON schema for at most 24 hours after it was last used, and restrictions for Covered Models. The first feature is structured outputs, which shapes a response to a schema. The second shares its grammar pipeline and is called strict tool use, turned on with `strict: true` on tools.